The user profile workflow on the Claude API attributes requests to end customers in three steps. First, call `POST /v1/user_profiles` once for each customer. Second, save the returned `uprof_` ID on your own customer record, because the call isn't idempotent. Third, send the ID in the `anthropic-user-profile-id` header on every request made for that customer. In the Python SDK, the first and third steps look like this:

```python
profile = client.user_profiles.create(name="Example Corp")
# store profile.id on the customer record
message = client.messages.create(
    model="claude-opus-5-6",
    max_tokens=16000,
    messages=[{"role": "user", "content": "Hello"}],
    user_profile_id=profile.id,
)
```